A freelance developer named Tomás is reading through a sample project before adapting it for a client. He cannot see how the scheduled job knows which agent to start or which sandbox to start it in.

In the daily-brief quickstart of the `anthropics/claude-quickstarts` repository, a Claude Managed Agents scheduled deployment, that link is made near the top of `agents/daily-brief/deployment.md`:

```yaml
name: Daily brief
agent: ./agent.md
environment_id: ./environment.yaml
```

The deployment is named "Daily brief". It refers to its agent and its environment by relative file path: `agent` points to `./agent.md`, and `environment_id` points to `./environment.yaml`. Although the second field's name ends in `_id`, its value in this quickstart is a path to a file. Tomás can open those two files to see the definitions that the deployment uses. The quickstart's files are applied with the `ant apply` command of the `ant` CLI.